**`all_results`: the combined download list of the reporting pipeline**

`all_results` joins the download results of the three pipeline steps in the Claude Cookbook notebook "Claude Skills for financial applications" (October 15, 2025). In its Python code, `excel_results`, `ppt_results` and `pdf_results` hold the results from the Excel, PowerPoint and PDF steps. The loop prints a line only when `result["success"]` is true, showing the file name from `os.path.basename(result['output_path'])` and the size in KB from `result['size'] / 1024`.

```python
import os

all_results = excel_results + ppt_results + pdf_results
for i, result in enumerate(all_results, 1):
    if result["success"]:
        print(f" {i}. {os.path.basename(result['output_path'])} ({result['size'] / 1024:.1f} KB)")
```